`order` sets the sort direction, `asc` or `desc`, on the Claude API's beta Get Project Usage endpoint, `GET /v1/organizations/analytics/projects` (Claude Enterprise, `read:analytics` scope). It applies to the field in `order_by`, or to the default sort field when `order_by` is omitted. The default is `asc` for the endpoint's sort column and `desc` when `order_by` names a metric, giving a top-N ranking. Using `order` without `order_by` returns 400 if the request has `group_by[]` or a filter on `rbac_group_id` or `user_id`.

```
GET /v1/organizations/analytics/projects?order=desc
```